**Q: Where does middleware sit relative to automatic retries in the Anthropic PHP SDK? And does it ever see a 429 or 500?**

Middleware, the code you wrap around the client's HTTP requests, sits inside the SDK's retry loop. It runs once per HTTP attempt, so each retry triggers it again. With the default of up to two retries, a single call can pass through your middleware three times.

It also sees error statuses. The `$next` closure, which forwards the request, returns a response for every HTTP status, 4xx and 5xx included. The SDK holds its typed exceptions until the entire middleware chain has returned. That ordering lets your middleware examine a 429 or 500 response, or return a different response in its place, before any exception is raised.